**Q: I have a personal Claude account and my company added me to its Team plan. How do I move between the two?**

The method depends on the email addresses. If your individual Claude account and your Team or Enterprise plan account are tied to the same email address, you can switch directly:

1. Click your initials in the bottom left corner.
2. Select the account you want.
3. Look for the check mark, which indicates the active account.

If the two accounts are on different email addresses, such as a personal address and a work address, log out of Claude and then log in with the other email address.